Granting or withholding use of Claude on a cloud platform is a decision made in the cloud account. For instance, whether a new engineer can use Claude there depends on what that account permits. The mechanisms that settle this are the cloud account's access controls, of which identity and access management (IAM) is an example.